**Misplaced points and bounding boxes**

If points or bounding boxes land in the wrong place after a switch to Claude Opus 5.6, inspect the constants in your rescaling logic. A leftover 1,568, the pixel and visual token limit on Claude Opus 4.6, 4.5 and 4.1, can produce the error. Replace it with 2,576 pixels for the long edge and 4,784 for visual tokens, the limits that come with automatic high-resolution image support on Claude Opus 5.6.